**Keyboard control of mod panes in Claude Code**

A mod can draw a pane in Claude Code, placed either beside the transcript or above the prompt. The keys that operate a pane are ordinary keybinding actions with the `pane:` prefix, and they can be changed in `~/.claude/keybindings.json`. Each binding in that file belongs to a context, which is the situation in which the binding applies. The scroll, resize and close actions belong to the `Pane` context, which is active when a mod's pane has keyboard focus.

Six actions move through a pane's content. `pane:scrollUp` (Up) and `pane:scrollDown` (Down) scroll when the pane has more rows than it can show. `pane:pageUp` (PageUp) and `pane:pageDown` (PageDown) move by a page, while `pane:top` (Home) and `pane:bottom` (End) jump to either end.

Size is handled by a pair of actions whose effect depends on placement. `pane:grow` (Ctrl+X Left or Ctrl+X Up) gives the pane more room, and `pane:shrink` (Ctrl+X Right or Ctrl+X Down) gives it less. Room means width for a pane beside the transcript and height for a pane above the prompt.

Closing has a wider reach than scrolling or resizing. `pane:close`, bound to Ctrl+X X, applies in both `Pane` and `PaneField`, so it still works while one of the pane's input fields or selects has focus.

Movement between controls is shared with the band above the prompt, the strip where mods draw buttons, input fields and selects. The `Pane` context binds Tab, Shift+Tab, Enter and Escape to the same above-prompt actions that the band uses: `abovePrompt:next`, `abovePrompt:previous`, `abovePrompt:press` and `abovePrompt:leave`. A pane's input fields use the `AbovePromptInput` context, and its selects use `AbovePromptSelect`.